A consulting firm's IT lead, Tomasz, wants analysts working in spreadsheets to get one set of tools and people building slide decks to get another. All of them use the Claude for Office add-in, and he needs a way to tell the programs apart.

Every request that the add-in sends to the bootstrap endpoint, the admin-hosted service that returns per-user configuration, includes a header identifying the Office host:

```
X-Claude-User-Agent: claude-<app>/<version>
```

Here `<app>` is `word`, `excel` or `powerpoint`, and `<version>` is the add-in build. A spreadsheet user might send `claude-excel/1.4.2`. Tomasz's handler can read the value and return different skills or MCP servers for each Office product. The same header also lets the endpoint gate the add-in to specific hosts for a given user. The `claude-for-msft-365-install` plugin's bootstrap command describes both uses.